**Missing voice dictation or refused cloud sessions in VS Code**

When voice dictation is unavailable in Claude Code for VS Code, or a cloud session is refused after a chat has started, check for an environment variable that Claude Code 2.1.336 tied to both behaviors on December 3, 2026. That variable is `CLAUDE_CODE_DISABLE_NONESSENTIAL_TRAFFIC`. If it has to stay set, claude.ai/code is the place to open the cloud session.